**Q: In what order do things get added to the history after Claude requests a tool? I've been saving only the tool call and dropping the text around it.**

Save the whole reply, and save it first. An agentic loop on the Claude API appends two messages per round. The first has the `assistant` role and holds all of `response.content`, including any text alongside the `tool_use` block in which Claude asked for the tool. The second has the `user` role, and its `content` is a list of `tool_result` blocks carrying the output. In Python, where `tool_use` is the request block and `result` is what your tool returned:

```python
messages.append({"role": "assistant", "content": response.content})
messages.append({
    "role": "user",
    "content": [{
        "type": "tool_result",
        "tool_use_id": tool_use.id,
        "content": json.dumps(result),
    }],
})
```

With both messages in place, the next request shows Claude its own call followed by the answer.